A developer at a software vendor keeps an inventory of third-party components in the company's help-desk product, with a column for the terms of each one. The team is adding an agent server from Anthropic that will run in the company's own cloud account, and that column is still empty.

The component is the server software of self-hosted Claude Managed Agents, the option where you host the agent service (the API, the agent loop, and storage for agents, sessions, and session history) along with the sandboxes. Its license is the Software License Agreement: Claude Managed Agents Server.

The agreement is published at https://www.anthropic.com/legal/self-hosted-managed-agents-license. The developer can enter that title and address in the inventory row for the server and read the terms there before the team installs it.